**Q: I figured `enabled` and `disabled` in the Claude Models API's thinking types travel together, so if a model rejects one it rejects the other. Can I check just one of them?**

No, you need to check each key separately. The `ThinkingTypes` object in the Claude Models API says which `thinking.type` values a model accepts on requests, and every key in it should be read on its own. For example, `enabled` can be false while `disabled` is true, meaning the model does not accept `enabled` as a thinking type yet does accept `disabled`.

The object has four keys, `adaptive`, `between_tools`, `disabled` and `enabled`. Look up the key that matches the exact `thinking.type` value you plan to send, without inferring it from another key.